**Paying the cache-read rate when retrying a refused request**

After a refusal in Claude's beta Messages API, a retry on an eligible fallback model can have its cache-creation tokens billed at the cache-read rate, covering the prefix that was warm on the model that refused. The retry has to arrive within 5 minutes, on the same platform, from the same organization and workspace, and with the same request body, apart from one optional appended `assistant` message; otherwise the result is a 400. The credit is claimed by copying the token from the refusal's `stop_details` into the body parameter `fallback_credit_token`.

```json
{
  "model": "<eligible fallback model>",
  "fallback_credit_token": "<value returned with the refusal>"
}
```